Code intelligence plugins in Claude Code connect Claude to a language server. Through that connection Claude can jump to a symbol's definition, find its references, and surface type errors directly, without scanning the directory tree. The plugins are a good fit for large codebases, because locating where a symbol is defined or used by searching files can consume many file reads and grep calls. Each developer's machine needs the language server binary for the language in question.